**Opting out of the browser use tool's classifiers**

The prompt injection classifiers attached to Claude's browser use tool scan browser output and steer the model to verify suspicious instructions before acting. This protection isn't ideal for every use case; one without a human in the loop is an example. Developers who want to turn it off opt out by contacting support at https://support.claude.com/en/. Even with the classifiers in place, the tool's other precautions, such as isolating the browser and restricting reachable hosts, remain important.